A customer quality representative notices that a defect report came out on the customer's plain form, and she asks why it was not given the plugin's own look. The `ncr-writeup` skill in Claude for Manufacturing does this on purpose. It writes the nonconformance report (NCR) in the plant's or the customer's controlled template, which is captured during the plugin's `onboarding` skill.

The NCR covers identification, the requirement cited, the condition found with measurements, the affected quantity with its reasoning, and the disposition-pending flag.

The skill's rule is that "a controlled document is never house-styled." An NCR has a contractual shape, and restyling it would make it wrong rather than nicer, so the report keeps the form that the template sets.